**After two `503` responses on a Claude Tag Bundle, the plugin change has no event and the repository event lists no repos. Did both fail?**

The Activity Feed can't settle that, because after a `503` it might not match what was stored. The two symptoms you describe are the known ones for the Claude Tag API (beta, Claude Enterprise only):

* **Plugins:** the request might record no event at all.
* **Repositories:** the request can record an event whose list of repository changes is empty.

Neither a missing event nor an empty list tells you the Bundle's state. Read the Bundle's plugin list to check the plugin change, and read its repository lists to check the repository change.